A systems manager at a transportation department keeps a spreadsheet of how she wants Claude set up, and she emails it to the administrator of each organization in her Claude for Government tenant, asking them to copy the values by hand. Some forget, and she has to chase them.

As a tenant administrator, she can replace that spreadsheet with the tenant-level Config page in the Claude for Government admin portal. The page lets her set tenant-wide defaults for product behavior, meaning values chosen at the tenant level instead of one organization at a time. She opens the tenant view of the admin portal, goes to **Settings > Config**, and sets the defaults there. For any setting that organizations shouldn't be able to change, the same page lets her lock it.